**How are the Claude button's two themes wired up in CSS? I expected a `claude-button-light` class too.**

The light theme needs no extra class: `.claude-button` by itself is the light button. It sets four CSS variables, `--claude-button-fill`, `--claude-button-fill-hover`, `--claude-button-text` and `--claude-button-border`, along with the layout. The dark class does nothing but give those four variables new values:

```css
.claude-button-dark {
  --claude-button-fill: #141413;
  --claude-button-fill-hover: #262624;
  --claude-button-text: #FAF9F5;
  --claude-button-border: #73726C;
}
```

Because it carries no layout or font rules, it goes beside the base class, never in its place:

```html
<a class="claude-button claude-button-dark" href="/auth/claude">
```

This applies to both the sign-in and Linked billing buttons for Claude Platform OAuth, a prerelease Beta Service that can change and might not be suitable for production use.